A research preview MCP tunnel in claude.ai can be identified from its tunnel page. Any one of three signs marks it: the page carries a **Beta** badge, it shows **Beta token**, or it lacks a **Connect tokens** section. A Claude Enterprise organization that already has such a tunnel should read the Upgrading from research preview guidance before it starts a Docker Compose setup.